A backend service that sends requests to the Claude API using an API key produces prompts and model responses that Anthropic's Compliance API will not return. The same holds for prompts entered and responses received in Claude Console. A team designing a Compliance API integration should not expect to retrieve that text through it. One case differs: a flagged message can be returned, and it comes from the Safety Cases API.